The enterprise-to-equity value bridge in the dcf-model skill (Anthropic's anthropics/financial-services repository) turns discounted cash flows into a share price. Present values (PV) of the projected free cash flows (FCFs) and of the terminal value add up to enterprise value, net debt is removed to reach equity value, and diluted shares convert that to a price. The letters below are placeholders.

```
(+) Sum of PV of Projected FCFs = $X million
(+) PV of Terminal Value = $Y million
= Enterprise Value = $Z million

(-) Net Debt [or + Net Cash if negative] = $A million
= Equity Value = $B million

÷ Diluted Shares Outstanding = C million shares
= Implied Price per Share = $XX.XX

Current Stock Price = $YY.YY
Implied Return = (Implied Price / Current Price) - 1 = XX%
```